Reading his logs, a student building a homework helper spots a call he never wrote. He registered one function, `convert_units`, yet a line named `ToolSearch` shows up among the printed calls, and he suspects a bug in his setup.

Nothing is broken. His project uses the Claude Agent SDK, where tool search is on by default. Tool search loads tools on demand: a tool's schema is deferred until Claude needs it. When he prints tool calls, whether from `ToolUseBlock` objects in Python or `tool_use` blocks in TypeScript, the output may include a `ToolSearch` call as Claude loads the deferred schema for his custom tool.

The extra line is possible, not guaranteed. To confirm that his converter ran, he checks `block.name` on each call instead of counting lines. Tool search is also the feature to look at when a server grows to dozens of tools.